Renée's airline assistant passes some travellers to a car-hire agent built and controlled by a partner company. Her team cannot edit it, so she doubts it can join a consolidation into one agent.

In the audit of Anthropic's single-agent-loop-kit, this is a case for the verdict `keep`, under which the full handoff stays and the subagent goes on taking over the conversation. The kit describes `keep` as rare. Only two kinds of subagent get it: one that must exchange several messages with the user itself, and one that an outside party controls, such as another company, a contract or a regulator.

Renée's partner agent meets the second condition. A subagent that should keep its own context but can work from one brief and hand back a result gets `as-tool` instead.